Sofia, a platform engineer at a media company, loops through her Workspace's roster and keeps asking for more until a reply comes back empty. She would like to know when to stop without that extra call.

The Claude API's List Workspace Members endpoint, `GET /v1/organizations/workspaces/{workspace_id}/members`, belongs to the beta organization endpoints and includes a boolean named `has_more` in its response. It reports whether further results exist in the page direction that was requested. Direction matters here: `after_id` asks for the page immediately after a given object, while `before_id` asks for the page immediately before one.

Sofia moves forward, so she reads `has_more` after each response. When it is `true`, she sends the response's `last_id` as `after_id` and fetches again. When it is `false`, nothing remains in that direction and her loop ends.